A short-lived access token, limited by the roles of a service account, is what a workload receives after the Claude Platform checks its request. The check consists of verifying the workload's signed OIDC token and comparing the claims with the federation rules. One of those rules must have been set up beforehand to bind the workload's external identity to the service account. This sequence is how Workload Identity Federation (WIF) grants access.